**Which helper scripts get proxy variables**

A DevOps engineer wrote two token scripts for Claude Desktop on 3P. The one for the private plugin marketplace works behind the proxy, and the one that fetches model credentials times out.

A plugin marketplace's `credentialHelper` script receives the app proxy (from `egressProxyUrl` or `egressProxyPacUrl` if set, otherwise the OS settings), resolved for the marketplace's host, as `HTTPS_PROXY` and `HTTP_PROXY`. The exceptions are when the environment that starts Claude Desktop already sets proxy variables, the host's proxies are all SOCKS, or no proxy can be resolved.

`inferenceCredentialHelper`, `bootstrapHeadersHelper` and helper scripts in `managedMcpServers` entries get nothing injected and run with the app's environment. She sets the proxy inside the failing script:

```sh
export HTTPS_PROXY=http://proxy.example.com:8080
export HTTP_PROXY=http://proxy.example.com:8080
```